**Filling in a feature matrix: thinking across tool calls**

*I maintain our team's wiki table of Claude features. For thinking across tool calls I need status, ZDR and platforms.*

The feature, which Anthropic's inventory agent tutorial demonstrates, has stable status. For zero data retention (ZDR) it is eligible, and your table should carry the caveat that restrictions apply to Covered Models.

It is stable on each of these seven platforms:

- Claude API
- Claude Platform on AWS
- Amazon Bedrock
- Amazon Bedrock (bedrock-runtime)
- Microsoft Foundry
- Claude Models on Google Cloud (Anthropic managed)
- Claude Models on Google Cloud (Google managed)

Bedrock and Google Cloud each count twice, so give them two rows apiece.